**Bounding the follow-up calls for a slow Skill in Python**

An Agent Skill doing long-running work can leave a Claude Messages API response paused, so Python code should keep resuming, up to a limit such as 10 attempts. Every attempt checks the stop reason, adds the full response content to the history, and resends with the current container ID, an unchanged `skills` list and the code execution tool.

```python
skills = [{"type": "anthropic", "skill_id": "xlsx", "version": "latest"}]
tools = [{"type": "code_execution_20250825", "name": "code_execution"}]
max_retries = 10

# response and messages come from the first request, which used skills and tools
for _ in range(max_retries):
    if response.stop_reason != "pause_turn":
        break
    messages.append({"role": "assistant", "content": response.content})
    response = client.messages.create(
        model="claude-opus-5-6",
        max_tokens=4096,
        container={"id": response.container.id, "skills": skills},
        messages=messages,
        tools=tools,
    )
```

This is the `pause_turn` handling loop.